**Q: I expected to hand-write a loop in C# that spots Claude's tool requests, calls the MCP server and returns the output. Is that necessary?**

The C# Model Context Protocol (MCP) client tutorial needs no such loop. It uses Microsoft.Extensions.AI and adds `.UseFunctionInvocation()` when building its `IChatClient`, which configures automatic tool (function) invocation:

```csharp
using var anthropicClient = new AnthropicClient(new() { ApiKey = builder.Configuration["ANTHROPIC_API_KEY"] })
    .AsIChatClient("claude-haiku-5-5")
    .AsBuilder()
    .UseFunctionInvocation()
    .Build();
```

With this setup, the client sends the user's input to the `claude-haiku-5-5` model. When the model asks for a tool, the client calls that tool on the MCP server and sends the result back to the model, then shows the response to the user. The tools are supplied separately, through the `Tools` property of `ChatOptions`.